Code review at a weather-alerts service turns up a helper meant to wrap every workspace membership operation, always passing the workspace ID as the first argument. The reviewer flags it, because the Admin API methods in Anthropic's Python SDK are not uniform.

Under `client.organization.workspaces.members`, `add` and `list` take the workspace ID positionally. `update` and `remove` take the user ID positionally and receive the workspace through the `workspace_id` keyword:

```python
client = anthropic.Anthropic()

client.organization.workspaces.members.update(
    "user_01WxYzAbCdEfGhJkMnPqRsTu",
    workspace_id="wrkspc_01JwQvzr7rXLA5AGx3HKfFUJ",
    workspace_role="workspace_admin",
)

client.organization.workspaces.members.remove(
    "user_01WxYzAbCdEfGhJkMnPqRsTu", workspace_id="wrkspc_01JwQvzr7rXLA5AGx3HKfFUJ"
)
```

The first call changes the person's role in that workspace, and the second takes them out of it. In a Claude Console organization, such member changes send an access token from `ANTHROPIC_AUTH_TOKEN`, with `ANTHROPIC_API_KEY` unset so that the SDK does not send the key instead. Claude Enterprise organizations work from the User management samples.